**Q: Is there a standard way for an MCP client to get an OAuth client ID automatically, with nobody filling in a form? And is supporting it mandatory?**

There is one, and it is optional. Model Context Protocol (MCP) clients and authorization servers MAY support the OAuth 2.0 Dynamic Client Registration Protocol, defined in RFC7591, which allows MCP clients to obtain OAuth client IDs without user interaction. An authorization server indicates support through `registration_endpoint` in its OAuth Authorization Server metadata.

Be aware that Dynamic Client Registration is deprecated as of MCP protocol version `2026-07-28`. It is included for backwards compatibility with earlier versions of the MCP authorization spec. New implementations should use Client ID Metadata Documents, in which the client ID is an HTTPS URL pointing to the client's JSON metadata.